The on-call runbook at a film-festival ticketing site has a blank entry headed "one attendee's login renewal failed, why?" The engineer filling it in wants the full list of suspects.

The site uses Sign in with Claude, currently in beta, and stores refresh tokens so it can get new ID tokens without another sign-in. When such a refresh returns `invalid_grant`, the runbook can list four possible causes:

- The attendee unlinked the app from their Claude account.
- The attendee clicked **Log out of all devices** on claude.ai.
- The refresh token expired.
- The refresh token was replaced, for example by a later sign-in with offline access, which ends the earlier tokens.

All four lead to one action: count the attendee as signed out and have them sign in again with offline access. Where tokens are kept per device, the attendee should start that sign-in.